**Usage credits after canceling a Claude subscription**

Usage credits are purchased funds that let Claude Pro, Max, and Ultra subscribers keep working at standard API rates after reaching an included limit. Canceling the subscription doesn't trigger a refund of them. The balance stays on the account, but it can only be spent while a paid plan is active. Refunds are otherwise limited to cases required by local law, cases of fraud, and certain account moves or closures involving credits bought directly from Anthropic.